**Q: I administer Claude Desktop, and Azure DevOps's SSH host is already on our allowed hosts list. So once people switch their remotes to HTTPS, there's nothing left for me to change, right?**

There is still a change to make. If your list of allowed hosts allows the SSH host for Azure DevOps, also allow the host that appears in the repository's `https://` URL. Examples are `dev.azure.com` and `your-org.visualstudio.com`, so look at the URLs your users are moving to and add the host you find there.

This applies to Claude for Government and Claude Desktop on third-party (3P), where Git over SSH to Azure DevOps will stop working in chats and tasks. On 3P, an Azure DevOps entry ending in `:22` means you should allow the HTTPS host on port 443. Have the change in place by January 4, 2027.